**Dropping two keys on follow-up turns, restoring them on recovery**

A shared request template that always includes the system prompt and tool definitions works for the opening call of a server-held Claude conversation and fails with a 400 on the next one. Blanking the fields with `null` fails the same way; the keys have to be removed. This is the rule for a message thread (beta, Messages API) continue request:

```json
"thread": {"type": "continue", "previous_message_id": "<previous response id>"}
```

Hold on to `system` and `tools` anyway, because a replay is a new create request and sends them.